**How much of a skill is in context at a given time**

Only about 100 words of a skill, its name and description, stay in context at all times. The SKILL.md body, for which fewer than 500 lines is the ideal, joins them whenever the skill triggers. Bundled resources have no size limit and come in only when they are needed, and a bundled script can run without being loaded at all. Anthropic's skill-creator skill (repository anthropics/claude-plugins-official) calls this three-level arrangement progressive disclosure. It treats the figures as approximations, so an author may exceed them when a skill needs the room.